**`IZoomVideoSDKChatHelper` (Zoom Video SDK for Linux)**

`IZoomVideoSDKChatHelper`, the Chat Helper, comes from `getChatHelper()` on the SDK object. The singleton-hierarchy guide of the partner-built Zoom plugin (anthropics/knowledge-work-plugins) lists `sendChatToAll(text)` and `sendChatToUser(user, text)` for sending, `getChatPrivilege()` for checking privileges (it returns a `ZoomVideoSDKChatPrivilegeType`), and `deleteChatMessage(messageID)`, which is host only. Incoming messages arrive when you implement `onChatNewMessageNotify()` in the delegate, the object that receives SDK callbacks.

```cpp
IZoomVideoSDKChatHelper* chat = video_sdk_obj->getChatHelper();

chat->sendChatToAll("Hello everyone!");
chat->sendChatToUser(user, "Private message");

// Delete messages (host only)
chat->deleteChatMessage(messageID);

ZoomVideoSDKChatPrivilegeType priv = chat->getChatPrivilege();
```